**Managed Agents compared with the Claude Agent SDK**

Managed Agents is a hosted agent harness that runs the agent loop and is configured through the Claude API. Its sessions live either in an Anthropic-managed cloud sandbox or in a self-hosted sandbox on your own infrastructure. You reach it from the SDK for your language, from the `ant` CLI, or from the REST API. Choose it over the Claude Agent SDK when Anthropic should host the agent.